A study that runs to its planned end closes once its final participant has finished the final visit and the data have all been collected and entered, with every query resolved and the database locked. Closure also includes the statistical analysis, the final study report, a close-out visit at every site and the archiving of study records. This definition of planned closure comes from Section 10.2 of Anthropic's clinical-trial-protocol skill in the anthropics/life-sciences repository.